"Four hundred contacts went out last month, so four hundred landed, right?" asks Dana, a revenue operations analyst checking a number before it goes on a slide. The answer, according to the manager-report skill in the Common Room plugin, is not necessarily.

The metric behind that kind of figure is `recordsAddedToSep`. It counts contacts sent to each destination whether the send succeeded or not, so failed attempts are inside the total. A destination is the place a contact was sent, such as an Outreach sequence or a Salesforce export. The metric also has a grouping rule: its grouping must include `sepDestination`, so the result always comes back split by destination.

When the distinction matters, the skill has Claude say what the metric counts, in words like "sends count attempts, successful or not". Dana should label her slide as attempts.